Claude's plugin auto-connect beta, which connects members to admin-configured plugins at login, stops signing a person in once that person leaves the organization. Access that a connected service has already granted is not ended by this: it lasts until it expires. Anthropic's advice to admins, given in the November 3, 2026 changelog entry, is to remove the departing person from that service as well, and to do so before their email address is reused.